**`sensitivityLabels` on devices without a management profile**

`sensitivityLabels` is the part of Claude Desktop's configuration that lists the Microsoft Purview labels the local Microsoft 365 connector blocks. On a device without a device-management profile, the user can edit that configuration and remove the list. Content carrying a listed label therefore isn't protected by this setting on such a device.